An agricultural science instructor opens the slides that Claude generated from his soil study and finds a chart label sitting on top of a heading, plus one slide packed too tightly to read from the back row.

Claude can make formatting errors when it generates slides in Claude.ai, so the prompt should explicitly mention checking for mistakes. Two requests address his symptoms: ask Claude to verify that no text or elements overlap, and ask it to use appropriate font sizes to prevent overcrowding. He adds a line such as: "Check the slides for mistakes. Verify that no text or elements overlap, and use font sizes that keep each slide from being overcrowded." Including that instruction in the initial request for a deck aims to prevent these formatting issues.